Sequential handling of custom tool calls means that a Claude Managed Agents (beta) client finishes one `agent.custom_tool_use` event before it reads the next. While a person decides on an approval, every other call waits. The call under review can also close in that time, for example after an interrupt or when the server archives the thread that made it. A client built this way goes on to run the tool anyway once the approval comes in.